**Per-app component support as the first step in plugin troubleshooting**

Per-app component support describes which parts of a Claude plugin each app loads, and it is the thing to consult when a component shows up on one surface and is missing on another. Check it before you start debugging. A local MCP server, one the app starts as a command, is the typical case: it loads in Claude Code and in Cowork sessions that run on the person's computer, and chat ignores it. Chat leaving that server unstarted is the surface behaving as designed.